To refuse a URL that Claude asks to `navigate` to with the beta browser toolset, throw (or in Python, raise) a `ToolError` containing a message. To permit it, let the function finish without a return value. The function receives a `BetaURLContext` followed by the URL as a string, and it is called a URL policy. You hand it to the toolset constructor as `urlPolicy` in TypeScript or `url_policy` in Python.

```typescript
function urlPolicy(ctx: BetaURLContext, url: string): void {
  if (url !== "https://example.com") {
    throw new ToolError(`blocked: ${url} is not allowed`);
  }
}

// MyBrowser: your driver subclass; backend: your automation wrapper.
const browser = new MyBrowser(backend, { urlPolicy });
```